**The guarded `session.status_idle` case in a Python loop**

`case "session.status_idle" if event.stop_reason.type != "requires_action"` ends a Claude Managed Agents (beta) stream loop on any idle event except one for pending tool calls. Here `answer_call` is your own handler. The loop doesn't cover dropped streams, restarts, or confirmations for built-in or MCP tools. It also still runs a tool whose call closed during approval, as after an interrupt or another client's denial. For production in Python, TypeScript or Go, consider the SDK's tool runners, which reconnect for you.

```python
with client.beta.sessions.events.stream(session.id) as stream:
    for event in stream:
        match event.type:
            case "agent.custom_tool_use":
                answer_call(event)
            case "session.status_idle" if event.stop_reason.type != "requires_action":
                break
```